**The remote comparison for Server Cards**

**The remote** is the comparison in which the MCP Inspector web client finds the entry on a Server Card that corresponds to the current Streamable HTTP or SSE connection. A Server Card is a static JSON description of an MCP server listing one or more remotes, each with a URL that may contain `{var}` templates. A remote matches when its URL, with those templates filled, equals the connected URL. The matching remote is then compared on transport type. If none matches, the Inspector (2.21.0 and later) reports that as a separate difference.